**Q: Coming from Claude Opus 4.8, where I had to ask for thinking summaries explicitly. Did Fable 5 flip that default?**

A: It did not. When Claude Fable 5 and Claude Mythos 5 launched on June 9, 2026, their `thinking.display` field defaulted to `"omitted"`. Claude Opus 4.8, Claude Opus 4.7, and Claude Mythos Preview had that same default, so the behavior you knew from Claude Opus 4.8 carried over.

To receive readable summaries of the model's thinking, you still had to opt in by setting `display: "summarized"` in the thinking configuration. What came back was a summary. Neither Claude Fable 5 nor Claude Mythos 5 ever returned the raw chain of thought.